Nadia maintains a booking app, and every morning she pastes the same paragraph into Claude Code before asking for anything: how her team names things, which folders to leave alone, and where the payment logic sits. On the days she forgets, the suggestions drift from the team's style.

The feature she needs is `CLAUDE.md`, a plain markdown file that Claude Code reads automatically at the start of every session in that directory. Nadia can move her paragraph into that file and write it as she would brief a capable new teammate on a first morning: how the team does things, what to avoid, and where the important pieces live. She does not have to mention the file in prompts or attach it by hand. If `CLAUDE.md` exists, Claude has already read it when she types her first request.